**Do I need to rebuild the agent and environment for every run?**

*I assumed each analysis in Claude Managed Agents needed a fresh agent, a fresh environment and a fresh session, so my script creates all three every time.*

Only the session needs to be new. The agent (model, system prompt, tools, MCP servers and skills) and the environment (a container template with packages and network access) are created once and reused across runs. A session is a running instance of that agent in that environment, and you start one per conversation. In the Python SDK, a new session points at the existing pair:

```python
session = client.beta.sessions.create(
    environment_id=env.id,
    agent={"type": "agent", "id": agent.id, "version": agent.version},
)
```

Add a `resources` list when the conversation needs an uploaded file mounted.